**Briefing script: walking a product owner through one hillclimb variant**

Use these talking points when someone who did not run the eval opens `report.html` and asks about the markers on a variant, meaning one version of the thing being tuned. The field names come from the `Variant` type of the `hillclimb/v2` schema.

*"It says some attempts were not scored. Did they pull the average down?"*
They did not. The "WARNING N not scored" badge comes from the optional `errors` field, and those attempts never enter the means. The field gathers failed attempts from `errors.jsonl` and rows marked `status:truncated`:

```ts
errors?: { total: number, by_class: { [cls]: number }, truncated: number }
```

Read `by_class` aloud if the listener wants to know what kinds of failure occurred.

*"There is a second warning. Is it the same problem?"*
It has a separate origin. A variant with `suspicious: { note: string }` gets a WARNING badge with a tooltip. A variant can carry either field, both or neither.

*"What does 'mixed' mean?"*
The `model` field, a string or an array of strings, records the distinct `row.model` values for the variant. The chip appears when there is more than one, so the results came from several models.

*"The score went up. Why is the cell uncoloured?"*
Heat-tinting depends on the `.significant` flag in `paired`, which has the shape `{ [split]: { [metric_id]: PairedDelta } }` and holds the per-case delta against the baseline for each criterion. A change within noise stays neutral. The numbers remain in `paired` for anyone who wants to audit them.